Minutes Conversation Memory, according to its listing in the Claude marketplace, never uploads the user's audio. Meeting text is treated differently from audio: it can leave the device, but the listing says this happens only when the user explicitly sends policy-authorized context to a connected cloud agent or summarizer. Absent such an action by the user, the text stays on the machine.